About 95% of the code on one engineering team was written by Claude, and that team was its company's most productive. Gains of 3–5x were documented on team projects, with individuals reporting more than 2x on routine tasks, and roughly 80% of a legacy research stack gave way to a new agent-native environment. All of these figures describe Deepgram, the speech-model company, as reported in Anthropic's customer case study.